Wanting the tightest possible sandbox, the developer of a translation-glossary tool chose restricted networking and named no permitted hosts at all. She expected the agent's terminology lookups to keep working, since they run on Anthropic's servers and not in the container. They came back with nothing.

In Claude Managed Agents, an environment with `limited` networking applies its `allowed_hosts` list to `web_search` and `web_fetch`, even though both tools run server-side. When that list has no hosts in it, `web_fetch` returns no page and `web_search` returns no search result.

To restore the lookups under `limited` networking, she lists the dictionary and terminology sites in `allowed_hosts`, accepting that each listed host becomes open to the sandbox as well. Naming the sites only in a tool's `allowed_domains` does not suffice here, because under `limited` networking they belong in `allowed_hosts` too.